**Q: I've hand-edited a Word file's XML as a redline. How can I confirm that the file is valid and that every edit was actually tracked?**

Run the validator from Anthropic's docx skill. It performs XSD (XML schema) checks, and `--auto-repair` fixes common issues:

```bash
python scripts/office/validate.py out.docx --original doc.docx
```

For a redline, meaning edits recorded as tracked changes, add `--author "<the name you redlined under>"`, which needs `--original`. The validator then reports any text you changed without a `<w:ins>` or `<w:del>` element around it. That mistake is easy to make by accident, and it is invisible in the view with changes accepted.